**Q: Tired of re-explaining my background at the start of every Claude Cowork task. Any fix?**

Give it standing context, meaning background that stays in place so that Claude has it without your repeating it for each task. Claude Cowork takes standing context through two features: global instructions and projects. Cowork is Claude working directly with your files, folders, and apps on multi-step tasks, and these two features are how you supply it with lasting background for that work. If you want guided practice, the Claude Academy course "Introduction to Claude Cowork" covers global instructions and projects in its part called "Make Claude Cowork yours."